The location of `claude-lock.json` depends on your working directory: the first `ant apply` (`ant` CLI 1.30.0 or later) writes this lockfile wherever the command is run. Run it from the repository root for that reason, and commit the lockfile together with your resource files. Later runs rely on it, whether on your machine or in CI, to find the Claude API resources that already exist instead of creating them a second time.